# Questions and answers: can I run Managed Agents outcomes yet?

**What is an outcome?**
It is a statement of what "done" looks like for a session in Claude Managed Agents. The agent produces an artifact, a grader scores it against a markdown rubric, and the agent revises until the outcome is met or its iterations run out.

**Does any model offer outcomes as a non-beta feature?**
No. Outcomes are in beta on every model. The status is identical for `claude-opus-5-6`, `claude-sonnet-5-5` and `claude-haiku-4-5-20251001`, so switching models does not change it.

**Which API carries the feature?**
The Managed Agents API does. That API has beta status itself, and it supports outcomes on all models.

**Where can I call it?**
Three platforms offer outcomes, each in beta:

- the Claude API
- Claude Platform on AWS
- Claude Models on Google Cloud (Anthropic managed)

**Is there something I must add to requests?**
Yes. Outcomes require the beta header `managed-agents-2026-04-01`.

**What is a beta header for?**
On Claude Platform, beta headers open access to experimental features and new model capabilities before those become part of the standard API. The value `managed-agents-2026-04-01` is the one that outcomes need.

**What does a call look like in the Python SDK?**
Sessions are reached through the `beta` namespace. This snippet retrieves an existing session and prints the result of each of its outcomes:

```python
session = client.beta.sessions.retrieve(session.id)

for outcome in session.outcome_evaluations:
    print(f"{outcome.outcome_id}: {outcome.result}")
```

Until an evaluation completes, `result` reads `pending`, `running` or `evaluating`.